**I set `RUST_LOG=anthropic=debug` and can see my Claude requests in the logs, so I expected spans in my OpenTelemetry backend as well. Nothing shows up. What did I miss?**

Logging and OpenTelemetry spans are set up separately in the Anthropic Rust SDK (in beta). `RUST_LOG=anthropic=debug`, together with a subscriber, shows the logs that the SDK writes through the `tracing` crate. Spans come from an optional Cargo feature, `opentelemetry-0_33`:

```bash
cargo add anthropic --features opentelemetry-0_33
```

With that feature on, the SDK emits one span for each request and sends it to the OpenTelemetry tracer provider that your application registers. Registering the provider is your application's job, so check that step too. The `telemetry` entry in the reference at https://docs.rs/anthropic shows the setup.